Idle sessions and their files can be removed from a device automatically after 1 to 3650 days without activity, while Projects, Spaces, memory, and uncommitted Code work on disk are left alone. On third-party (3P) deployments, Claude Desktop v1.52386.0 (2026-09-10) introduced one setting per surface for this: `chatSessionRetentionDays` for Chat, `coworkSessionRetentionDays` for Cowork, and `codeSessionRetentionDays` for Code. No sessions are removed for a surface whose setting is absent. To pause every automatic deletion for particular users as a legal hold, an organization sets `sessionRetentionHold` for them.